Claude Tag settings for a Slack channel or workspace never include the instructions of an attached Bundle. That stays true even for the read that shows what applies in a channel. The settings are also independent of attachments: neither attaching nor detaching a Bundle changes them. A Bundle's instructions are held in the Bundle object instead. These rules come from the Claude Tag API, which is in beta and available to Claude Enterprise organizations only.